**New to this SDK: what control do I get over the HTTP side?**

*Before adopting the Anthropic TypeScript SDK I want to know which knobs exist for the network calls it makes.*

There are two levels of control. By default the library requires a global `fetch` function to be defined, and you can either replace that function or tune it.

To replace it, pass your own to the client or polyfill the global:

```typescript
import fetch from "my-fetch";

const client = new Anthropic({ fetch });
// Alternatively: globalThis.fetch = fetch;
```

To keep the function and only adjust its settings, supply `RequestInit` options (the settings object that `fetch` accepts) through `fetchOptions`:

```typescript
const client = new Anthropic({
  fetchOptions: {
    // `RequestInit` options
  }
});
```

Proxy configuration uses this second route.